For roughly four hours after a turn is recorded, storage may not return its content to the Compliance API, perhaps because it has yet to arrive. Retrieve local session messages shows such a turn as an empty `content_unavailable` message with the reason `not_yet_available`. That label promises nothing: reading again might produce the content, or it might produce another reason. Once about four hours pass with the content still missing, the reason becomes `not_captured`.